**Q: My understanding is that in the Zoom plugin's rest-api skill, I should take Team Chat path names from the reference file and use the examples folder only to see how calls fit together. Correct?**

Yes. The Team Chat reference, `references/team-chat.md` in the partner-built Zoom plugin for Claude (anthropics/knowledge-work-plugins), is meant for endpoint discovery and inventory. It is the place to find out which Zoom Team Chat API endpoints exist and how their paths are spelled.

The `../examples/` directory has a different job. The reference puts it this way: "Use `../examples/` for orchestration patterns, not as the canonical source of path names." An example can show how calls are combined, while the exact path should come from the reference, whose methods and paths are generated from the official Zoom API Hub `paths` object.